**Why Claude Desktop refuses some saved session files**

A saved Claude Code session can be turned away twice, once when the user selects it and once when the first message goes out, if a different user owns its file or if the file is writable by its group or by everyone. Claude Desktop looks no deeper than owner and mode, and makes the check only on hosts able to report ownership. So for `/resume` on Linux or macOS SSH hosts (Amazon Bedrock, Claude Desktop 6.28899.6 or later), restrict write access on the host's `~/.claude` to the SSH user.